**The Sequence connector for Claude: an overview**

Sequence appears in the Claude marketplace with the description "Billing, invoicing, and revenue data tools for Sequence." Its connector lets Claude work with a user's billing and revenue data in Sequence. According to the listing, the purpose is to let the user answer revenue and billing questions in plain language, so the user does not have to navigate dashboards and exports to reach the answer.

The listing describes five key features. The connector can look up customers, track invoices, inspect billing setup, review credit notes and report on revenue. The last of these pulls invoiced revenue to support reporting and analysis, and the tools that serve it include `getInvoicedRevenue`, `getRevenueJournal`, `listRevenueJournals` and `getRevenueWaterfall`.

A tool here is a named operation that the connector makes available to Claude. Eighteen of them are named in the marketplace listing, and their names follow a simple pattern. Nine begin with "get" and eight begin with "list," and between them they cover customers, invoices, billing schedules, products, prices, credit notes and revenue. The one exception to the pattern is `whoami`. Several kinds of record have a tool in each form, as with `getRevenueJournal` and `listRevenueJournals`. The count of 18 reflects the listing as published, which also carries a note that more tools are coming soon.